Depositing money or making a purchase will not change where a customer stands among the Claude API's usage tiers. Someone who adds funds in the hope of being promoted to the next level has misunderstood the mechanism. Tier assignment is automatic, which means that spending is not a way to trigger a move upward and that the customer has no action to take to be placed in a usage tier.